**When did Claude Design stop being one person's side project?**

The turning point was an idea pitch session at an Anthropic Labs team offsite. Nate Parrott, the product designer who built Claude Design, recalls that every person there used it to throw together slides, often in the middle of the meeting just before their turn to present. It was the moment he first realized how compelling the tool was. According to Parrott, that session convinced the Labs team to staff it, and Claude Design moved from being a side project to being a real project.